**Q: How do I block a computer use action before it runs? And if my check returns `None`, does the action go through?**

Pass a function called `confirm` when you create your instance of the computer toolset, the beta class for computer use in the Anthropic Python and TypeScript SDKs. The SDK calls `confirm` before every action. In Python, the action runs only if the function returns `True`. Anything else, including `None`, refuses the action, so a check that returns nothing blocks it. When an action is refused, Claude is told that a person turned it down.